**Q: What do the bracketed labels after citations in a termination-review memo mean?**

They record where each citation came from. The `termination-review` skill in the employment-legal plugin (Anthropic's claude-for-legal repository) tells Claude to tag every citation in the plan. A citation retrieved from a legal research connector is marked `[Westlaw]`, `[CourtListener]` or the name of the MCP tool. A web result is marked `[web search — verify]`, a citation recalled from training data is marked `[model knowledge — verify]`, and one the user supplied is marked `[user provided]`.

According to the skill, citations tagged `verify` carry higher fabrication risk and should be checked first. Claude is also told never to strip or collapse the tags.